**I'm new to data work and never learned SQL. Would that stop me from analyzing our data through the Sigma connector in Claude?**

According to its Claude marketplace listing, it shouldn't. The listing says that the Sigma connector lets users perform detailed analysis using natural language and uncover insights without writing SQL, the language commonly used to query databases. In its own words: "Perform detailed analysis using natural language, and seamlessly uncover insights without writing SQL." That is the listing's description of the product, and under it you would phrase your question about your Sigma data in ordinary language in the Claude interface instead of composing a SQL statement yourself.